# Questions and Answers: Get External Key for Claude on Google Cloud (Anthropic Managed)

**How is the URL built?**
It starts with `https://claude.googleapis.com/v1/projects/`, continues with the project and `/locations/global/claudeOrganization/invoke`, and ends with the endpoint path `/v1/organizations/external_keys/` and the key's ID. The segment `/v1/` therefore appears twice, and the location is `global`.

```bash
curl https://claude.googleapis.com/v1/projects/$ANTHROPIC_GOOGLE_CLOUD_PROJECT/locations/global/claudeOrganization/invoke/v1/organizations/external_keys/$EXTERNAL_KEY_ID \
    -H 'anthropic-version: 2026-10-21' \
    -H "Authorization: Bearer $(gcloud auth application-default print-access-token)"
```

**Where does the credential come from?**
The shell runs `gcloud auth application-default print-access-token` and places its output in the `Authorization: Bearer` header.

**What does the endpoint return?**
Get External Key returns an `ExternalKey` object. That object is a CMEK (customer-managed encryption key) external key config owned by the caller's organization, and each call retrieves one config, chosen by its ID.

**Which fields does a successful response contain?**
The endpoint's example 200 response, which describes an AWS key, has these fields:

- `id`, with the value `"ekey_01SDCCSbTxrXDpWc1phhtcfK"`
- `type`, which is `"external_key"`
- `display_name`, shown as `"prod-us-key"`
- `geo`, shown as `"us"`
- `attachment`, an object shown as `{"type": "attached"}`
- `provider_config`, an object that holds the key provider's fields
- `created_at` and `updated_at`, two timestamps
- `user_profile_id`, with the value `"uprof_01SDCCSbTxrXDpWc1phhtcfK"`

**Which value belongs in `EXTERNAL_KEY_ID`?**
The variable takes the External Key's ID, the value found in `id`. In the example, that is the string beginning with `ekey_`, not the display name `prod-us-key` or the `uprof_` value.